# Three Agent Processes Compared: Analysis, Generation and Validation

The plugin-dev toolkit for Claude Code plugins, published in Anthropic's claude-plugins-official repository, includes a reference called `system-prompt-design.md` with system prompt templates for different agent types. Its first three patterns each cast the agent as an expert and each prescribe six steps.

| | Pattern 1: Analysis | Pattern 2: Generation | Pattern 3: Validation |
|---|---|---|---|
| Purpose | Analyze code, PRs or documentation | Create code, tests or documentation | Validate, check or verify |
| Role | Expert analyzer | Expert engineer | Expert validator |
| Step 1 | Gather Context | Understand Requirements | Load Criteria |
| Step 2 | Initial Scan | Gather Context | Scan Target |
| Step 3 | Deep Analysis | Design Structure | Check Rules |
| Step 4 | Synthesize Findings | Generate Content | Collect Violations |
| Step 5 | Prioritize | Validate | Assess Severity |
| Step 6 | Generate Report | Document | Determine Result |

Gather Context appears in two columns at different positions. The analyzer begins with it, while the engineer first works out what needs to be created and then reads existing code, docs or tests for patterns. The validator has no step by that name; it loads the validation criteria and then reads the target.

The later steps show what each agent delivers. In the analysis template, Synthesize Findings means grouping related issues, and Prioritize means ranking them by severity, impact or urgency before the report is produced. In the generation template, the agent verifies what it created and then adds comments or explanations as needed. In the validation template, the agent must reach a clear pass/fail determination, and its last step allows a pass only if the criteria are met.